**Long Claude Code sessions and new subagents**

Before August 7, 2026, a long-running Claude Code session could reach a point where it refused to spawn another agent because it had already spawned 200. Version 2.1.224 ended that refusal. Limits on concurrency and on depth remained in force, so subagents are still bounded in those two ways. The restriction that went away was the per-session spawn cap of 200 subagents.